**Practice set: does this Claude Code permission rule match?**

Each item gives a rule and a tool call. Decide whether they match, then read the answer.

1. *Rule `Bash(npm run build)`, and Claude runs `npm run build`.* It matches. The text in parentheses is a specifier, and this one names that exact command.
2. *Rule `Read(./.env)`, and Claude reads the `.env` file in the current directory.* It matches.
3. *Rule `WebFetch(domain:example.com)`, and Claude fetches from example.com.* It matches.
4. *Ask rule `Bash(run_in_background:true)`, and a Bash call runs in the background.* It matches, and you see a prompt. This is the `Tool(param:value)` form, which deny and ask rules use to act on an input parameter. `Agent(isolation:worktree)` works the same way for Agent calls requesting a git worktree. Allow rules stay with each tool's specifier syntax, since approving one parameter value wouldn't show the call is safe overall.
5. *Deny rule `Agent(model:opus)`, and the call's `model` is a full model ID.* It doesn't match. The rule targets Agent calls requesting the Opus model tier, but Claude Code compares the literal input before any normalization, so only the alias `opus` matches.
6. *Deny rule `Skill(skill:<name>)`, and the skill is called by its alias.* It matches. This rule applies to the skill under any of its names, such as its alias or display name.
7. *Deny rule `Stop Task`, and the tool labeled that way in the transcript runs.* It doesn't match. Rules and hook matchers need the canonical name, `TaskStop`, and deny and ask rules written with the label produce a startup warning.